**What does dragging things into a Cowork project actually do?**

*New to Cowork. If I drag a PDF and a whole folder into my project, do both get copied somewhere?*

They're handled differently. An individual file, such as your PDF, is copied into the project's first folder. A folder is mounted as an additional project folder, so it joins the local folders that Claude can read and write in that project's sessions.

There's an exception for things the project already covers. A file or folder that is already inside one of the project's folders stays where it is, and Cowork neither copies nor mounts it. Dragging a subfolder of an existing project folder therefore doesn't add a new entry.